**We already have a few date-range overrides on our TRES Finance costing method. My understanding is that sending one new period would wipe out the others. True?**

That is correct. The TRES Finance mutation `updateCostBasisStrategyByDate` replaces ALL strategy periods, so the `strategyPeriods` array you send becomes the full set of date-specific overrides. For this reason the tres-cost-basis skill in the TRES Finance plugin for Claude Code tells Claude to fetch the existing periods with the `getCostBasisStrategyByDate` query before updating a period-based configuration, so that they are not accidentally overwritten. Any existing period you want to keep has to be included in the array alongside the new one.